**What exact wording should I look for in `/plugin` to confirm a plugin's hooks were dropped because of a duplicate name?**

There are two openings, depending on the kind of hooks. In Claude Code v2.1.296 or later, when two enabled plugins from different marketplaces share a manifest name, the copy that lost its hooks gets a note on the **Errors** tab of `/plugin`. For hooks defined in `hooks/hooks.json`, the note starts with `Its hooks.json hooks do not run`. For a hooks module, it starts with `Its hooks module does not load`. Either note also names the copy that holds the name, which is the one whose hooks Claude Code kept.